# Worked example: reading a Claude Tag Bundle Domain with a path pattern

A Bundle Domain is a network rule that allows or blocks requests in the sessions that can use a Claude Tag Bundle. Here is a sample HTTP 200 response from Create Bundle Domain, a beta endpoint of the Claude API:

```json
{
  "id": "apr_01SvpyRQK3nN6eH9uhRA7n1q",
  "action": {"type": "allow"},
  "bundle_id": "capp_011CZkZjLP1cWxj5EtMmdgbq",
  "created_at": "2026-12-01T17:00:00Z",
  "match": {
    "condition": null,
    "hosts": ["example.com"],
    "methods": ["GET", "HEAD", "OPTIONS"],
    "path_patterns": ["^/docs(/|$)"],
    "ports": [443]
  },
  "read_only": false,
  "type": "bundle_domain",
  "updated_at": "2026-12-01T17:00:00Z"
}
```

Start at the top level. `"type": "bundle_domain"` names the kind of object, and the other seven fields are `id`, `action`, `bundle_id`, `created_at`, `match`, `read_only`, and `updated_at`. The two timestamps are equal here, and `read_only` is `false`; a value of true would mean that this API cannot update or delete the rule.

Now take the entry in `path_patterns`, an RE2 regular expression. A pattern can match anywhere in the path, so `^` pins this one to the start. After `/docs`, the group `(/|$)` demands either a slash or the end of the path.

| Path on `example.com` | Matches `^/docs(/\|$)` |
|---|---|
| `/docs` | yes |
| `/docs/intro` | yes |
| `/docsearch` | no |
| `/v2/docs` | no |

The path is one of several parts of `match`: this rule covers the three listed methods on port 443 of `example.com`. A request body that omits `path_patterns` gets the default, null, which covers every path, so send the pattern when the rule should be limited to `/docs`.